# Briefing: Context7 in the Claude marketplace

**What it is.** Context7 has a listing in the Claude marketplace at claude.com/marketplace/plugins/context7-connector. Its tagline reads "Up-to-date docs for LLMs and AI code editors." An "Add to Claude" link on the listing, which opens in a new tab, is the way to add it from that page.

**What it does.** Context7 fetches up-to-date code examples and documentation and places them directly in the context of a large language model (LLM). A model's context is the material it has in front of it while it produces a response, so the fetched documentation is available to the model as it writes code.

**What the listing claims.** Three benefits are asserted in the listing's own words: "No tab-switching, no hallucinated APIs that don't exist, no outdated code generation." A hallucinated API is a programming interface that a model presents as real although it does not exist. These statements are the listing's claims about Context7.

**Which tools it provides.** The listing names two tools:

- `resolve-library-id`
- `query-docs`

**In short.** Context7 supplies current documentation and code examples to LLMs and AI code editors, offers the two tools `resolve-library-id` and `query-docs`, and can be added to Claude from its marketplace listing.